**Q: My Console Admin API key gets a 403 when changing a member's role. Would a personal key or a service account key get through instead?**

Not by default. Changing a role is a sensitive action in the Claude Admin API, meaning a request that can change who has access, weaken protections or move data. Out of the box, a Claude Console organization blocks every kind of API key from these: Console Admin API keys, personal keys and service account keys alike. The 403 carries the code `api_key_sensitive_actions_disabled`.

Send an access token with the `org:admin` scope, and unset `ANTHROPIC_API_KEY`, because the SDK and the `ant` CLI send the key when both are set. An admin can lift the block with the exception for API keys, but then someone who finds a leaked key can perform those actions too.